# Network access levels in Claude Code cloud environments

A Claude Code cloud session runs inside a cloud environment, a saved configuration that includes one network access level. Cloud sessions are available on Pro, Max, Ultra, and Team plans, and to Enterprise users whose seat includes Claude Code. The level is set in the **Network access** field of the environment dialog and governs the outbound connections that a session can make.

| Level | What the session's network allows |
| :- | :- |
| **None** | No outbound access |
| **Limited** | The default allowlist (package registries, GitHub, cloud SDKs) while **Allow package managers** is checked, plus the domains you list |
| **Full** | Any domain |

The level applies only to traffic that passes through the session's network allowlist. Several kinds of traffic take another path and work at all three levels.

GitHub is reached through a separate proxy. MCP connectors that you enable in your own environments travel through Anthropic's servers. Shared environments behave differently: one set to **None**, or ever saved at **Limited** with **Allow package managers** cleared, can start sessions without the connectors whose hosts aren't listed.

The Anthropic API is another exception. Claude Code's own requests reach it even at **None**. Calls that your code makes to the API skip the allowlist too, apart from a set of blocked Claude API calls.

An organization can also open domains from its Claude Tag settings. Outside the unified HIPAA configuration, the domains allowed in the **Everywhere** settings at **Organization settings > Claude Tag** are reachable through the agent proxy, whichever level the environment uses.